**Q: I'm defining types for our Claude API client. When a user gets removed from an RBAC group, can the response's `type` vary, or can I hard-code it?**

You can treat it as a constant. The Remove RBAC Group Member endpoint returns a `DeletedRBACGroupMember` object, and its `type` field, which names the deleted object type, is always `"rbac_group_member_deleted"` for RBAC Group Members. That string is also the field's default. The other two fields, `rbac_group_id` and `user_id`, are ordinary strings.

The call is `DELETE /v1/organizations/rbac_groups/{rbac_group_id}/members/{user_id}`. It is open to Claude Enterprise organizations only, and it doesn't work on groups provisioned by an identity provider (source type `"scim"`).